To get the plant's `safety:` lines without writing any output files, the `daily-production-report` skill in Claude for Manufacturing swaps one flag on the morning-plant-pulse engine. Those same lines are also the only thing that survives a failed run: a subtotal that does not reconcile makes the engine list its failed checks and exit 2, and everything it wrote then goes unused. Each run prints a short summary. The script is `pulse_compute.py`, and the flag, given instead of `--out`, is `--safety-only`:

```
python3 -I ../scripts/pulse_compute.py --exports exports --safety-only
```